**Q: How does traffic from connectors and local MCP servers leave my machine during a Cowork task? Does it all go through the VM?**

A: It generally bypasses the virtual machine (VM) where Claude runs shell commands. Claude Desktop handles connector requests outside the VM and usually sends them through Anthropic's servers, which contact the service. If your organization deploys Claude Desktop with its own model provider, Claude Desktop contacts each connector's service directly from your computer instead.

Desktop extensions and local Model Context Protocol (MCP) servers run on your computer, outside the VM, and use your computer's network connection. MCP servers that a plugin adds are usually outside the VM too, though in some setups Claude might start them in the VM or contact them from it.